**Most of our PHP `with()` calls on Managed Agents classes pass arguments by position, not by name. Are we safe from the `type` change for Claude API version 2026-10-21?**

No, positional calls need editing too. In Anthropic's PHP SDK for API version `2026-10-21`, `with()` has no `type` parameter on a class whose required `type` can hold only one value. Those classes are nearly all beta Managed Agents classes under `Anthropic\Beta`. Remove the type argument from each positional call, and every argument that followed it moves up one place.

Named calls fail with a clear message. A leftover `type:` makes PHP throw "Unknown named parameter", and deleting the argument fixes it:

```php
// Before
ManagedAgentsTextBlock::with(text: 'Hello Claude!', type: Type::TEXT);

// After
ManagedAgentsTextBlock::with(text: 'Hello Claude!');
```